**Our sandbox image has served Anthropic's hosted Managed Agents service for months. It should work untouched with a self-hosted server, correct?**

Don't assume so. Audit it against what a self-hosted Claude Managed Agents server requires of a custom image:

- **Packages:** Git 2.38 or later, `curl`, `jq`, and ripgrep. On Kubernetes, also an `nc` that supports `-z`, `-w`, and IPv6.
- **Shell settings:** `histchars`, `HISTFILE`, `INPUTRC`, and `TERMINFO`, set in the Dockerfile before any `USER` line.
- **Scripts from the release archive:** `cma-with-repositories` and `cma-with-egress`, installed as executables in `/usr/local/bin` and run before the worker starts.

Check the scripts carefully, because one gap is silent: a worker that starts without `cma-with-repositories` runs the session with no repository, and your client receives no error.